`model.train()` fits the scVI model in the scRNA-seq integration workflow of the scvi-tools skill, part of Anthropic's bio-research plugin. The workflow allows at most 200 epochs, turns on early stopping with a patience of 10, and sets the batch size to 128. Afterwards it plots the training history from the `elbo_train` entry of `model.history`.

```python
model.train(
    max_epochs=200,
    early_stopping=True,
    early_stopping_patience=10,
    batch_size=128
)

model.history["elbo_train"].plot()
```